**Q: While running `/claude-api cost-optimize`, is reviewing our instruction text a separate job, or part of the same pass?**

It is part of the same pass. The cost workflow treats the prompt text as one of its input-token levers and runs the `prompt-audit` subcommand at that step. That audit covers the prompt surface alone: prompts, skills and tool descriptions. Its pattern tables are the reference for spotting dated prompt text, meaning wording written for an older Claude model. Two things come out of it, a report and a proposed diff, and both fold into the cost workflow's deliverables. Skipping it is reasonable when both conditions hold: the prompt surface is small, and it was audited recently. A large prompt, or one that nobody has reviewed lately, should go through it.